**Q: Our fleet is fully enrolled in MDM. Any reason to push Claude Code policy to the devices instead of setting it in the Claude Enterprise admin console?**

There is one: tamper resistance. Endpoint-managed settings, which IT deploys directly to devices, give stronger guarantees on enrolled devices than server-managed delivery, because the operating system prevents users from tampering with them.

You can deploy them as native OS policies (macOS managed preferences or the Windows registry, through Jamf, Intune, Group Policy and similar tools) or as a `managed-settings.json` file pushed to the system path. Protect that file with OS-level permissions so end users cannot modify it.

Be aware that if server-managed settings deliver any keys at all, Claude Code ignores the endpoint-managed settings entirely.